**Annotated build steps: four services, one Claude deployment in Microsoft Foundry**

A repository holds services in Python, TypeScript, Rust and Java. All four call Claude in Microsoft Foundry and authenticate with Microsoft Entra ID, Microsoft's identity service. Anthropic's client SDKs support Foundry through a platform-specific package or client class, so the install steps differ by language.

**Python.** The main `anthropic` package includes Foundry support. The second line is there for Entra ID.

```bash
pip install -U "anthropic"
pip install azure-identity
```

**TypeScript.** Foundry has a dedicated package, `@anthropic-ai/foundry-sdk`. Entra ID adds `@azure/identity`.

```bash
npm install @anthropic-ai/foundry-sdk
npm install @azure/identity
```

**Rust.** Support is switched on by the `foundry` feature of the `anthropic` crate, and `tokio` is added with two features. The last line, which brings in `anyhow` and the Azure crates, is for Entra ID.

```bash
cargo add anthropic --features foundry
cargo add tokio --features macros,rt-multi-thread
cargo add anyhow azure_core azure_identity
```

**Java.** Two Anthropic artifacts go into the build together, the core SDK and the Foundry artifact. In Gradle, with version 3.27.0 as in Anthropic's examples:

```kotlin
implementation("com.anthropic:anthropic-java:3.27.0")
implementation("com.anthropic:anthropic-java-foundry:3.27.0")
```

The Java service also needs `com.azure:azure-identity` for Entra ID, at the latest version on Maven Central.

If one of these services does not use Entra ID authentication, its Entra ID additions can be left out: `azure-identity` in Python, `@azure/identity` in TypeScript, the third `cargo add` line in Rust, and `com.azure:azure-identity` in Java.